`event.origin` is the value that the Smart Embed Event Contract tells an integration to validate on Zoom Smart Embed events. The contract, a reference in the phone skill of the partner-built Zoom plugin for Claude, writes the check this way:

```
event.origin === https://applications.zoom.us
```

It is the first item under the contract's heading on security and resilience.